**Claude can't find a file it wrote earlier in this same Slack thread. I thought files stayed with the thread permanently?**

They don't. Claude Tag works on each thread in an isolated workspace, and that workspace is recycled after a period of inactivity. Files that existed only inside it are gone once that happens.

Three kinds of work survive the recycling:

- work pushed to a branch
- work opened as a pull request
- work posted into the thread

If the missing file reached none of those places, ask Claude to recreate it. For long-running work, ask Claude to commit and push early or to post drafts into the thread as it goes.